A developer who needs to look up which granular OAuth scopes go with a given Zoom API endpoint can use an endpoint-to-scope mapping that ships with a Claude plugin. The mapping credits Zoom's own developer documentation, at developers.zoom.us/docs/integrations/oauth-scopes-granular. It is part of the oauth skill of the partner-built Zoom plugin in Anthropic's knowledge-work-plugins repository on GitHub, at the path `skills/oauth/references/granular-scopes.md`.